A game studio ran a three-month trial of approved-only add-ons in Claude Desktop. The producer now has two questions for the account's Owner: how to drop one tool from the approved set, and how to end the restriction altogether if the trial is scrapped.

Both changes concern the desktop extension allowlist on Claude Team and Enterprise plans, which limits the local MCP servers that members can install. Both are made in **Organization settings > Connectors**. To take an extension off the list, open the three-dot menu on its row and select **Remove from allowlist**. For an extension that the studio uploaded, select **See details** first. To let members install any extension again, turn off the **Limit the desktop extensions that your team can install on their desktop.** toggle. An Enterprise member whose custom role sets **Libraries** to **Can manage** can edit the list but not the toggle.